**Q: Before I let Claude Code near my repo: it asks before changing files, right?**

By default, yes. Anthropic's October 2025 article "Fix software bugs faster with Claude" states that Claude Code, its command line tool for agentic coding, requests permission before modifying files by default, and that "every edit is local, permissioned, and reversible." Once it has identified an issue, the article says, Claude Code proposes targeted fixes that match the project's coding style and conventions and follow its existing patterns and architectural decisions. To review what it did, the article suggests this prompt:

```
> Explain the changes you just made
```